**`ResultMessage.total_cost_usd` and `ResultMessage.usage`**

`.total_cost_usd` and `.usage` are the per-run metrics that every `ResultMessage` carries in the Claude Agent SDK. They cover input and output tokens, cache reads, cache writes and turn count. Since `ResultMessage` is the last event that `ClaudeSDKClient.receive_response()` yields, Python code reads the metrics from the final element of the collected events.

```python
# client: an open ClaudeSDKClient that has just been sent a query
messages = [m async for m in client.receive_response()]
print(messages[-1].total_cost_usd)
print(messages[-1].usage)
```